**Q: I published discovery metadata on our authorization server and figured that covered it. Does the MCP server need its own for self-hosted Claude Managed Agents?**

It does. Workload authorization grants, the signed JWTs that the deployment exchanges for access tokens, depend on two metadata documents.

The authorization server publishes RFC 8414 or OpenID Connect metadata, which is the one you already have. The MCP server publishes RFC 9728 metadata at the well-known address. If the MCP server's `401` gives a `resource_metadata` address, the metadata has to be served there as well.

Both documents must be served with no redirect, so check each address, including the one for the document that is already live.